The Share button, at the top right of a Claude artifact, is how a user gives other people access to it. After clicking Share, the user chooses what each person can do. Nobody else can open the artifact until it has been shared, and the people invited need a Claude account. On Team and Enterprise plans, an organization owner decides whether artifacts can be shared outside the organization.